Last quarter a museum's finance officer, Helen, estimated an unbilled security-contractor cost at month end, then saw it counted twice once the real invoice arrived. Her guesses also drift, because each month she estimates differently. The journal-entry-prep skill in Anthropic's finance plugin addresses both troubles in its advice on accounts payable accruals, the entries for goods or services received but not yet invoiced. It says to reverse the accrual in the following period and recommends auto-reversal; the skill lists a missing reversal among common errors because it causes double-counting. It also asks for a consistent estimation methodology period over period. The basis for each estimate should be documented, whether that is the PO (purchase order) amount, the contract terms or the historical run-rate. Finally, Helen should track actual amounts against what she accrued and use the comparison to refine future estimates.